Exporting user prompts but not Claude's responses from Claude Desktop on 3P (third-party deployments) takes several steps, because the `userPrompts` category of `otlpContentCapture` includes responses. Begin by updating every device, as older versions keep sending them. Omit `rawApiBodies` from the category list. Then edit the Claude Code managed settings with the highest priority (a per-user Windows registry policy is the wrong place). There, `parentSettingsBehavior` should be `"merge"`, or Claude Code can drop the restrictions Claude Desktop applies. The switch itself goes in the `env` block of those settings: `OTEL_LOG_ASSISTANT_RESPONSES` with the value `0`.